`instructions`, when customized for on-demand compaction (Claude API, beta `compact-2026-09-04`), do not add to the server's summarization prompt. They substitute for all of it. Whatever the default prompt asked for is therefore gone, and the custom text has to state on its own that the reply should be text only, with no tool call. A blank value is treated as though `instructions` had not been supplied.